**Questions and answers for school and district leaders on Claude for Teachers**

*What is Claude for Teachers?*
It is Anthropic's free offering for US K-12 educators and districts. It provides premium Claude features, such as teaching skills and a connection to evidence-based curricula aligned to state standards.

*What does a school or district pay?*
The plan for US K-12 schools and districts is listed as free. Anthropic notes that prices shown leave out applicable tax and that extra usage limits apply.

*Who receives access?*
Every educator on the school or district domain gets Claude for Teachers, brought together in one workspace.

*How are the accounts run?*
They are centrally managed by the school or district. Enterprise-level features include role-based access controls and single sign-on, abbreviated SSO.

*Which agreements are part of the plan?*
The plan includes K-12 terms and a student data privacy agreement. It also states that models are never trained on conversations.

*Did an outside standard shape the privacy approach?*
Anthropic says that the product is informed by the AFT Gold Standard. By Anthropic's account, Claude for Teachers is built to the privacy standard for student data protection that was set by the American Federation of Teachers (AFT).

*Is there a sign-up date?*
Yes. Those who sign up by June 30, 2027 get a full year of free access.

*Could the offer change?*
It could. Prices and plans are subject to change at Anthropic's discretion.